A rheumatologist has written that his trial aims "to see if patients feel better," and a colleague tells him that is too vague to measure or defend. The clinical-trial-protocol skill in Anthropic's anthropics/healthcare repository shows the form it expects from Claude in the primary row of the Objectives and Endpoints table.

The primary objective is stated as a clear hypothesis, for example "To evaluate the efficacy of [intervention] compared to [control] in [population]". The primary endpoint specifies the measurement, for example "Mean change from baseline in [measure] at Week 24", and it must be specific, measurable, clinically meaningful and regulatory-acceptable. The justification column explains why that endpoint is appropriate by citing similar trials, FDA guidance gathered in the skill's Step 1 research, and clinical meaningfulness. The table has one primary row, with a target of about 15 lines.